An integration that calls the Zoom REST API needs an OAuth app identity and that app's secret. To get them, open Zoom Marketplace, go to the OAuth app and look under App Credentials. The Zoom plugin for Claude, found in Anthropic's knowledge-work-plugins repository, says in its REST API environment variables reference that the identity belongs in `ZOOM_CLIENT_ID` and the secret in `ZOOM_CLIENT_SECRET`. It treats both keys as required, with no condition attached.